**The OpenAlex plugin for Claude: an overview**

OpenAlex is a plugin listed in the Claude marketplace. It lets Claude search OpenAlex, which the listing describes as "the free and open index of the world's scholarly research." The plugin comes with skills that teach Claude three kinds of work: finding literature on a topic, checking reference lists, and mapping who works on a field.

Each kind of work has its own named skill, and the plugin includes three in all:

- check-references
- literature-search
- research-landscape

The literature-search skill handles the finding of papers. It looks up scholarly papers on a topic with OpenAlex and reports them together with the exact query behind them, so the reader sees how the results were obtained alongside the results themselves. According to the marketplace listing, it is meant for cases such as a user asking for papers, studies, evidence or prior work on a topic, or asking for a reading list.

The research-landscape skill looks at the people and organizations behind a topic. Using OpenAlex, it maps the leading authors, institutions, countries, journals and funders, and it shows how output on the topic has grown. One case that the listing names for it is a user asking who publishes most on something.

The remaining skill, check-references, covers the checking of reference lists. All three skills draw on the same index, OpenAlex, and they differ in the question that each one answers.